The numbers in a generated protocol's statistics section come from a saved calculation. Sample size results are stored in `waypoints/02_sample_size_calculation.json`, and Claude uses them across the whole of Section 9 (Statistical Considerations, roughly 600 lines), taking their exact values for Section 9.2 on sample size determination. That direction appears in Step 4, Clinical Protocol Operations and Statistics, of the clinical-trial-protocol skill in Anthropic's GitHub repository anthropics/healthcare.